The `sonnet` and `opus` model aliases in Claude Code are short names that point to a specific model, and the target depends on the cloud platform. Claude Code 2.1.332 (November 25, 2026) changed `sonnet` to Sonnet 5.5 on Google Cloud's Agent Platform and on Microsoft Foundry, and it changed Foundry's `opus` alias to Opus 5.5. On Amazon Bedrock, `sonnet` did not change and stayed at Sonnet 4.5.